**Writing frontmatter that sets tools and a model**

Suppose a Claude Code skill should help new developers, use `Read`, `Grep`, `Glob` and `Bash` without permission prompts, and specify `sonnet` as its Claude model. The SKILL.md frontmatter expresses this in YAML, one field per line, opened and closed by `---`:

```yaml
---
name: codebase-onboarding
description: Helps new developers understand the system works.
allowed-tools: Read, Grep, Glob, Bash
model: sonnet
---
```

The result is the `codebase-onboarding` skill. Note that bare `Bash` pre-approves shell commands in general, so it belongs only in trusted skills.